A grant-writing assistant for nonprofits is built in Python, and its developer needs one foundation's Claude calls on Amazon Bedrock tied to that foundation's own project. She searches the client's options for a setting that selects a project and finds only a workspace ID argument.

That argument doesn't name the project for Enterprise Frontier Safeguards (EFS), the feature that keeps retained prompts and responses in customer-controlled storage. The Anthropic SDK's `bedrock-runtime` client calls `InvokeModel`, which takes the project ID from the `X-Amzn-Bedrock-ProjectIdentifier` header. With the latest SDK version and its Bedrock package installed, the call looks like this:

```python
from anthropic import AnthropicBedrock

client = AnthropicBedrock(aws_region="us-east-1")

message = client.messages.create(
    model="us.anthropic.claude-fable-5-2",
    max_tokens=128,
    messages=[{"role": "user", "content": "Hello"}],
    user_profile_id="uprof_011CZkZCu8hGbp5mYRQgUmz9",
    extra_headers={"X-Amzn-Bedrock-ProjectIdentifier": "proj_abc123def456"},
)
```

`user_profile_id` is the profile linked to that project. The header deserves a check, since a request without a project can be served without EFS and raise no error.